**Why a Salesforce query returns `expr0` and `expr1`**

Fields named `expr0`, `expr1` and onward show up in the response to a grouped SOQL query as aliases for computed values, and an alias supplied in `SELECT` takes their place. The records that hold them are `AggregateResult` records, which Salesforce returns with `GROUP BY`. For subtotals, the grouping becomes `GROUP BY ROLLUP(...)` or `CUBE(...)`. The computed values themselves come from the SOQL aggregates, which Anthropic's claude-tag-plugins salesforce plugin lists as `MIN()`, `MAX()`, `SUM()`, `AVG()`, `COUNT()`, `COUNT(field)` and `COUNT_DISTINCT(field)`.

```
SELECT Industry, COUNT(Id) FROM Account GROUP BY ROLLUP(Industry)
```